GC AI's effect on NDA review is described in a quote that Anthropic's case study attributes to Cecilia Ziniti. The quote concerns a legal team supporting a global sales organization closing deals across dozens of countries. Before GC AI, a single NDA redline cycle (marking up a nondisclosure agreement) "could take half a day." With the team's playbook loaded, attorneys get "a first-pass redline with cited reasoning in minutes," and the team absorbed a 30% increase in deal volume without adding costs to the legal team.